**Can one psql session do the whole swap on Kubernetes?**

*Our DBA gave me an admin login for a self-hosted Claude Managed Agents restore. I'd like to paste all the SQL in at once.*

Expect to connect twice. With the dispatcher, sandbox pods and servers stopped, log in as the database administrator, connect to the `postgres` database, and rename:

```sql
ALTER DATABASE <database> RENAME TO <database>_upgraded;
ALTER DATABASE <database>_restored RENAME TO <database>;
```

Next, connect to `<database>` as `<role>`. Both values are named in your connection string, found in `migrate.database.url` in the server values file, or in `database.url` if that isn't set. Run:

```sql
ANALYZE;
```

This rebuilds the statistics that PostgreSQL plans queries with. If it warns about system tables, you can ignore those warnings.